**Several releases behind: must I step through each one?**

*Question:* I inherited a self-hosted Claude Managed Agents install that's well out of date. I assume I have to install every version in order until I reach 0.20.0? I'm also unsure which one we have.

**Answer:** Sequential installs aren't necessary. A self-hosted Claude Managed Agents deployment on any release earlier than 0.20.0 can move straight to 0.20.0, skipping the releases in between.

To identify your current release, find the archive that the deployment was installed from. Each release ships as a `.tar.gz` file, and the release number is part of that archive's name. If the number is lower than 0.20.0, the upgrade applies to you.